At month's end, the developer of a pet-grooming appointment assistant splits the product's running costs by vendor. Prompts and responses are now being written to a bucket in the company's own cloud account, and she can't tell which vendor column that bucket belongs in.

It belongs in the cloud provider's column. The bucket is customer-owned storage, part of Enterprise Frontier Safeguards (EFS), which is in beta. Customer-owned storage keeps a workspace's data in the customer's cloud account instead of Anthropic-managed storage, and Anthropic doesn't charge for it. The cloud provider does bill for it, under these items:

- storage
- reads
- writes
- key operations
- network transfer, where it applies

She records no Anthropic charge for the bucket and takes those five items from the cloud bill.